A civil rights clinic student takes a call from her client's brother, not the client, and is unsure how to record a contact that came from someone else.

The `--add` mode of `/client-comms-log`, a skill in Anthropic's legal-clinic plugin (Claude for Law School Clinics), has a field for this. The client-side party is either the client's name or "third-party: [description]" for opposing counsel, a family member and the like. The mode also captures the required case ID, the date and time (default now), the student's name, and the duration or length, such as "10 min call". Direction is `in` for client to clinic and `out` for clinic to client. Medium is one of:

```
call | email | text | letter | in-person | video | voicemail-left | voicemail-received
```

She records the brother as a third party and the medium as `call`.